**Do I have to switch on each computer use action separately?**

*I assumed that with `computer_toolset_20260801` I need to list every action I want, and that zoom is off until I opt in. Right?*

No. In the Claude API's computer use toolset, all 17 member tools (the individual actions) start enabled, `zoom` among them. You only touch the optional `configs` parameter to change something. It is an object keyed by member name, and each member accepts two settings: `enabled`, which defaults to `true`, and `defer_loading`, which defaults to `false` and is used for tool search. Any member you leave out of `configs` keeps those defaults.

This entry changes `zoom` alone and leaves the other 16 members as they were:

```json
{
  "type": "computer_toolset_20260801",
  "configs": { "zoom": { "enabled": false } }
}
```